A batch of 3–5 annotations is the size Claude is told to aim for when proposing PDF markup, because a small proposal is easy for the user to review. To let the user see what changed, `get_screenshot` is meant to be the last command in every batch, and annotations that belong together go into a single call to the `interact` tool. These guidelines come from `/pdf-viewer:annotate`, a command of the PDF Viewer plugin in anthropics/knowledge-work-plugins.